One collected work item is the most a sandbox pod ever gets. After collection, its `worker` container is in one of two states, busy with that item or finished without starting another, and neither state leads to a new assignment. Later work for the same CMA session waits until the Sandbox has been suspended and the next pod exists. This rule is enforced by `cma-dispatcher` from the anthropics/anthropic-cli repository.